**Interleaved thinking: ZDR eligible? HIPAA?**

Yes to both, with one caveat. Interleaved thinking, the Claude feature that reasons between tool calls, is eligible for zero data retention (ZDR), though restrictions apply to Covered Models. It is also eligible for HIPAA readiness. The applicable endpoint is `/v1/messages`.

The feature itself covers select models only, and its status depends on the model. On the Claude API, for example, Claude Opus 5.6 has it as available, while Claude Opus 4.5 and Claude Haiku 4.5 have it in beta on the Messages API, only with the deprecated extended thinking. Model coverage also varies from one platform to another.